A zsh user who wants completion for Claude API commands writes a script to `"${fpath[1]}/_ant"` and then restarts the shell. Running `compinit` as shown below is the alternative to a restart:

```bash
ant @completion zsh > "${fpath[1]}/_ant"
autoload -U compinit && compinit
```

The script comes from `ant @completion`, the generator in Anthropic's `ant` CLI, which also produces scripts for bash, fish and PowerShell.